Every Friday, an operations lead named Graham copies usage figures into an email for engineering managers. He suspects that they already open the reports themselves and that he could drop the chore.

The Compliance API activity feed records views of usage reports, with a separate type for each report. `platform_usage_report_claude_code_viewed` means that the Claude Code usage report was viewed, and `platform_usage_report_messages_viewed` means that the messages usage report was viewed. One request covers both:

```http
GET /v1/compliance/activities?activity_types[]=platform_usage_report_claude_code_viewed&activity_types[]=platform_usage_report_messages_viewed
```

Each activity has an `actor` and can include `created_at`, so Graham can see who looked and when. The feed covers the authenticated tenant: the caller's parent organization, or the organization itself if it has no parent. The `activity_types[]` filter cannot be combined with `exclude_activity_types[]`.